The strategy type `clear_tool_uses_20250919` tells the Claude API's context editing feature (beta) to remove old tool results from a transcript. Place it in `context_management.edits`:

```json
{"type": "clear_tool_uses_20250919"}
```

The request has to go through `client.beta.messages.*` and carry the beta `context-management-2025-06-27`. With Claude Opus 5.6 or Claude Sonnet 5.6, the model gets no warning before results are cleared. Test that it stores what it needs in memory in time, or list the tool in `exclude_tools`.